**We use async tools with the Claude SDK's message thread helper. What does a replay do with in-progress results, and what if a call errors out early?**

A replay is the new create request with the full conversation that the helper for message threads (beta on the Claude API) sends when a thread can't be continued. Two kinds of async tool block are resent just as you originally sent them: a `tool_result` block that has `status: "running"`, and a later block for such a call.

Early failures need action from you. When a call to the helper fails before any response begins, with an API error for instance, the helper discards the messages you passed to that call. Hold on to them in your own code and send them again.